Consider an application on Claude Managed Agents that has two agents and one environment but starts sessions all day. The agents and the environment seldom change, and the `ant` CLI manages them from files synced by hand or from CI. The sessions come and go with the application's work, so SDK code handles them. This arrangement follows the recommended split, phrased as "CLI for the control plane, SDK for the data plane".